**Running an agent repeatedly without hosting a scheduler**

Developers who want an agent to do its task at set times do not need to build a scheduler or host one when they use Claude Managed Agents. A cron schedule sets the timing, and every firing opens a fresh session in which the agent carries its task to completion. Anthropic calls this mechanism a scheduled deployment, and it entered public beta in June 2026.